Owning the work all the way from a customer's problem to a solution that has shipped is what marks a particular kind of role on Claude Academy. The ownership covers the whole arc and not just one stage of it. People who carry that responsibility, namely product people, designers and makers, are called builders in the course "AI Fluency for builders".